# Attestations of failure and accepted risk in Security posture results

In the Claude Compliance API, an attestation activity in the Activity Feed has a value in its `status` field, such as `completed`, `accepted_risk`, or `control_failed`. The daily check against the Security posture endpoint treats the last two differently.

For an attestation in effect, `accepted_risk` pairs with two response statuses, `attested_accepted_risk` and `failed_check_accepted_risk`, and `completed` pairs with `attested_completed`. The value `control_failed`, an attestation as Failed, has no partner. An `attested`, `changed`, or `renewed` activity with that value is Expected when `attestation` is `null` and the entry's `status` is `failed` or any status given by the automatic check. From the end date on (`review_date`, in UTC), `not_attested` is accepted as well. The one required action comes when `status` leaves `failed` from the end date on, and it is taken once.

The reverse situation is row 11 of the decision table. The entry shows `failed` with a `null` `current_value`, while the newest stored activity is absent or has some value other than `control_failed`. The store is then missing an attestation as Failed. Ordinary Look into verdicts wait for the next run that reads the organization to repeat them, but row 11 follows the placeholder rules, as does row 10. A placeholder is a stand-in record kept apart from stored activities. For row 11, act once when `status` leaves `failed`.

An accepted risk can also drop out of the response. When the newest activity is `attested`, `changed`, or `renewed` with `accepted_risk`, the attestation is `null`, and `status` is `passed`, `matches_profile`, or `exceeds_baseline`, the verdict is Expected and the check stores a placeholder.